**The alert attached to the wrong moment**

Sofia, a site reliability engineer, wants a script to run at the moment Claude Code is about to ask her whether a command may proceed. She attached the script to the event that follows tool execution, and it stays quiet while the question waits on screen.

Her script is a hook, a command that Claude Code runs on a named lifecycle event, and a hook on the wrong event type won't fire when expected. Three events are easy to mix up:

- `PreToolUse` fires before tool execution.
- `PostToolUse` fires after tool execution, so it can't undo the action.
- `PermissionRequest` fires when Claude Code is about to ask the user for permission.

Sofia's hook is under `PostToolUse` and belongs under `PermissionRequest`. She moves it to that key inside the `hooks` object of her settings file, then runs `/hooks` to confirm that it appears under the correct event.